**Email Template Design – Automations.app: the plugin and its reusable parts**

Email Template Design – Automations.app is a plugin in the Claude marketplace on claude.com. Its purpose, according to its listing, is to build reusable, responsive HTML email templates. A responsive template is one whose layout adapts to the screen it is read on. The listing names four kinds of email: newsletters, launches, ecommerce and transactional messages.

The plugin is made of skills, each handling one named job. There are 13 of them, spread across template design, accessibility, QA (quality assurance) and export. Creating or exporting HTML requires no account.

Two of the skills show what "reusable" means at different scales.

At the level of the brand, `email-brand-template-system` builds a reusable brand email design system. It has three parts:

- color and typography tokens, which are named values that stand for design choices;
- rules for text and for images;
- documented template variants.

At the level of a single piece of an email, `email-template-blocks` designs portable HTML email template blocks and reusable modules. A block is one section of a message that can be used again in another. The skill covers headers, heroes (the prominent opening area of an email), buttons, feature rows, dividers and footer variants.

Both skills deal in variants, though of different things. The brand system skill documents variants of a template, while the blocks skill designs variants of the footer, alongside the other five kinds of module.